**Q: Latency matters more than depth for my request router, and the budget is tiny. Which Claude model string goes in the API call?**

Put `claude-haiku-5-5` in the call. That is Claude Haiku 5.5, the current Haiku, meant for high-volume, latency-sensitive work such as routing, classification and extraction. A request for something "fast" or "cheap" resolves to it, and so do several other wordings: plain "haiku", the versioned "haiku 5.5", and phrases such as "newest haiku" or "latest haiku". You can check the ID and its live limits with the Models API in the Python SDK:

```python
m = client.models.retrieve("claude-haiku-5-5")
m.max_input_tokens   # context window (int)
m.max_tokens         # max output tokens (int)
```

Copy the ID exactly, because a guessed or constructed model ID causes an API error.